Tool result stability is a work item of the MCP Core Primitives Working Group, part of the Model Context Protocol community. It covers three questions. One is what stability means for a result type. Another is an identity for that type that clients can compare and pin. The last is how schema changes are classified as compatible or breaking, and how those changes are signalled.